The `/claim-chart` skill in Anthropic's claude-for-legal `litigation-legal` plugin builds patent claim charts and civil element charts, and it states that it does not conclude. Its wording is absolute: "Not infringement, not non-infringement, not liability, not non-liability. Ever." The limit covers both directions of each question, so the skill declares neither that a patent is infringed nor that it is not.